**Briefing for administrators and Owners: Inference hooks controls and their side effects**

Several Inference hooks settings in a Claude Enterprise organization change what your AI security server, the service that allows or denies governed requests, has to cope with. Agree on these with the team that runs it.

**Verdict timeouts.** There are two, and each accepts 1 to 10,000ms. The general verdict timeout starts at 5,000ms and also governs tool call frames. File frames use **File verdict timeout (ms)**, which starts at 10,000ms.

**Validate tool calls.** When this is on, a response that produces a tool call frame waits for the verdict. Shadow mode doesn't lift that wait.

**Check files.** Each checked upload waits for its verdict, again in shadow mode too. Before an Owner enables it, confirm that the server has rules for the file frame. A server that allows frame types it doesn't know will otherwise approve every file.

**Enforce verdicts.** Enforcement adds the server's round trip to every governed request in the organization. Ask for fast verdicts and a load test before a large rollout.

**After the circuit breaker trips.** Sustained webhook failures (exchanges with no usable verdict) suspend enforcement, and an Owner has two routes back:

1. Wait for automatic recovery. Anthropic starts probing the server 3 minutes after the trip, at most about once per minute. A valid allow or a valid deny resets the breaker and enforcement resumes. A webhook failure leaves it tripped, and probing continues.
2. Turn **Enforce verdicts** back on, which an Owner may do at any time.

Configuration changes by an Owner end the automatic checks, so don't edit settings during a trip and then expect the probes to restore enforcement.